A walking-tour company's guide bot stores conversation history as one line of text per speaker. Now that `claude-opus-5-6` asks for weather lookups, the developer is unsure how to rebuild the history for the follow-up call, since a lookup request is more than a sentence.

Anthropic's cURL example for Claude tool use shows the layout. The second request's `messages` array has three turns, ordered user, assistant, user:

```json
"messages": [
  {"role": "user", "content": "What is the weather in Paris?"},
  {"role": "assistant", "content": [
    {"type": "text", "text": "Let me check the weather."},
    {"type": "tool_use", "id": "toolu_abc123", "name": "get_weather", "input": {"location": "Paris"}}
  ]},
  {"role": "user", "content": [
    {"type": "tool_result", "tool_use_id": "toolu_abc123", "content": "72°F and sunny"}
  ]}
]
```

Only the original question is a plain string. Claude's turn is a content array, a `text` block followed by the `tool_use` block that requests the tool. The last turn is also an array, holding the `tool_result` block, so the bot's storage has to keep blocks as well as strings.